**Looking up candidate data in Breezy Hire through Claude**

Eleven tools retrieve candidate data from a Breezy Hire instance connected to Claude. Besides `get_candidate` itself, there are tools named for evaluation material (`get_candidate_assessments`, `get_candidate_background_checks`, `get_candidate_questionnaires`) and for files (`get_candidate_resume`, `get_candidate_documents`). Two refer to custom data, `get_candidate_custom_attributes` and `get_candidate_custom_fields`. The remaining three are `get_candidate_conversation`, `get_candidate_meta` and `get_candidate_stream`. These tools are part of Breezy HR MCP, a plugin listed on the Claude marketplace.